**Which spec covers the document an MCP client fetches after getting a 401?**

RFC 9728, Protected Resource Metadata (PRM). It is one of the standards that authorization in the Model Context Protocol (MCP) builds on, and it applies to servers on HTTP-based transports.

When a request has no valid token, the MCP server answers `401` with a `WWW-Authenticate` header. The client then fetches the PRM document, which gives it `authorization_servers` and `scopes_supported`. For a protected test server at `http://localhost:3000/mcp`, you can read the document without a token:

```bash
curl http://localhost:3000/.well-known/oauth-protected-resource/mcp
```

The output should contain your server's URL and the issuer of your authorization server.